**Recognizing a shell command that awaits approval**

An agent in Claude Managed Agents, a beta product, tries to run `pip install -r requirements.txt` through its `bash` tool, and that tool requires approval for every call. The stream shows the pause in two places: `"evaluated_permission": "ask"` gives the outcome, and `"evaluation": {"type": "always_ask"}` names the policy behind it.

```json
{"type": "agent.tool_use", "id": "sevt_01def...", "name": "bash",
 "input": {"command": "pip install -r requirements.txt"},
 "evaluated_permission": "ask", "evaluation": {"type": "always_ask"},
 "processed_at": "2026-03-25T14:01:45Z"}
```

Alongside those fields sit the ID, tool name, input and timestamp, all within one `agent.tool_use` event.